When organization names come up during a conversation with Claude, they can be recognized automatically and tied to official Candid profiles. An answer about trends in climate philanthropy, for example, links the organizations it mentions. This behavior comes from the "Find mentioned organizations" capability of the Candid connector, the beta integration that gives Claude on paid plans access to Candid's nonprofit and foundation data.